**With resizing set to error, does Claude receive my image completely untouched? Separately, can `"downsize"` get a 9,000 px panorama through?**

No on both counts. Marking an image block with `"transformations": {"oversized_image": "error"}` in a Messages request affects resizing only. Format conversion and orientation correction still run, and the image is still padded, though padding never throws away content.

The hard limits are enforced independently of this setting. The Claude API caps the longest side at 8,000 px, and many-image requests have a stricter per-image limit. Breaking either one is its own rejection, and no value of `oversized_image` gets an image past it. Your 9,000 px panorama has to be scaled down before you upload it.